While writing an alert handler for a car-dealership chat assistant, a developer reaches the branch that fires when Claude Platform reports that an Anthropic employee looked at the company's data. She wants the alert to say why it happened, and she wants a way to confirm that the record itself is sound.

The report is an `anthropic_access` event, produced by Access Transparency and found in the Compliance API Activity Feed. Its presence means that someone at Anthropic viewed the organization's data. Automated safety monitoring, where no person sees content, doesn't generate one.

For the why, she looks up the event's reason in the reason codes, which describe the types of reasons Anthropic would access content. For confirmation, Access Transparency events can be verified with the transparency log. Her handler can point the on-call engineer to both.